`idle` is the session status that Claude Managed Agents (beta) requires before `sessions.update()` can change a session's tools or MCP servers. It means that the agent has stopped working and is awaiting input. A session in the `running` status must be interrupted first. Async tools add a caveat: with them, `running` can mean that the agent is merely waiting for a call, and sending an interrupt ends that work.